A stream loop that hangs forever after reconnecting to a Claude Managed Agents session may have its duplicate check in the wrong place. Suppose the event that ends the turn was in the `events.list()` response and its ID was recorded. When that event shows up on the live stream, a `continue` for known IDs jumps past the break conditions. The fix is to limit deduplication to event handling and always evaluate the terminal checks on `session.status_terminated` and `session.status_idle`.